**Before pressing retry on the Compose preparation commands**

A developer running a veterinary clinic's appointment agent has already tuned the new `.env` when one of the commands that prepare a release of self-hosted Claude Managed Agents on Docker Compose reports an error.

Save first. Those commands overwrite the new `.env` and `compose.config.yaml` on every run, so copy any edits elsewhere, then retry in the same terminal. The failing command decides how much to repeat:

- **`tar` failed:** fix the cause and rerun all the commands.
- **`keep-names.sh` or `cp` failed:** follow the error, adding database or volume names to the old `.env` only if it asks. Then rerun just those two commands from the old Compose directory.

Don't extract the archive again in the second case, because that would erase any fix made to the new `docker-compose.yml`.